A theater company's props database links to reference images that crew members uploaded to Claude chats. One link, a `claude_file_...` ID that did not come from a message's `generated_files` array, now returns 404, and the developer wants to know what happened to it.

For this kind of ID, the Claude Compliance API's fix is to reconcile against recent `claude_file_uploaded` or `claude_file_deleted` activities in the Activity Feed. Both strings can be passed to the `activity_types[]` filter of `GET /v1/compliance/activities`. The chat's `claude_chat_deleted` activity deserves a check as well, since files deleted with a chat have no `claude_file_deleted` activity; a retention-policy chat deletion records no `claude_chat_deleted` either.

If the file was deleted, its content is gone. The activity records remain in the feed for the 6-year retention window.